`anthropic.String`, `anthropic.Int` and `anthropic.Bool` are Go SDK helpers that wrap certain Claude Managed Agents parameter values. `System` and `Title` take `anthropic.String(...)`, `Version` takes `anthropic.Int(...)`, and `Enabled` takes `anthropic.Bool(...)`. An agent's `Name`, a session's `EnvironmentID` and the agent `ID` given to a session are assigned unwrapped.

```go
anthropic.BetaSessionNewParams{
    Agent: anthropic.BetaSessionNewParamsAgentUnion{
        OfBetaManagedAgentsAgent: &anthropic.BetaManagedAgentsAgentParams{
            ID:      agent.ID,                     // plain
            Version: anthropic.Int(agent.Version), // wrapped
        },
    },
    EnvironmentID: environment.ID,                  // plain
    Title:         anthropic.String("Code review"), // wrapped
}
```